# Worked example: logging a served complaint with `/matter-intake`

This example follows the sample matter "Acme Corp v. Company" through `/matter-intake`, a skill of the litigation-legal plugin in Anthropic's claude-for-legal repository. All names and dates are sample data.

**Deriving the status.** The company was served with a complaint, so the matter's `source` field, which records how it arrived, is `complaint-served`. The skill derives `status` from that field, and this value gives `active`.

```yaml
  status: active
  stage: pleadings
  source: complaint-served
```

A `subpoena` or `regulator-inquiry` would also have given `active`. Had Acme sent only a `demand-letter` or made a `pre-suit-threat`, the status would be `threatened`. A matter raised by `internal-report` defaults to `threatened` and is `active` if a formal process has started.

**Recording the legal hold.** In the sample, a hold has already been issued, so the `legal_hold` block of the `_log.yaml` row is filled in.

```yaml
  legal_hold:
    issued: true
    issued_date: 2026-02-15
    scope: "Sales org 2023–2026"
    custodians: ["Jane Smith", "R. Chen", "T. Patel"]
    last_refresh: 2026-02-15
    next_refresh: 2026-08-15
    released: null
```

The block has seven fields, and `custodians` is a list of names. If no hold existed, the skill would flag the gap. It does not issue the hold, since that act belongs to the user.

**Confirming.** Before these outputs are written, the skill tells Claude to show the user both the log row and the content of `matter.md`, the narrative intake file. The prompt reads: "Here's what I'll write. Flag anything wrong or thin before I commit."